WIF, short for Workload Identity Federation, lets workloads holding SPIFFE identities authenticate to the Claude API. The credential it takes from them is a JWT-SVID, which is an ordinary signed JSON Web Token, and that token has to be OIDC-compatible. It may come from SPIRE or from any other SPIFFE-conformant issuer. One SPIFFE credential type is excluded: WIF accepts JWT-SVIDs only and does not accept X.509-SVIDs.